About 555k words, or 2.5M Unicode characters, is the amount of text that fills the 1M token context window of Claude Haiku 5.5. That is fewer words than the approximately 750k that earlier Claude models fit into the same token count. The gap comes from how text is split into tokens: Claude Haiku 5.5 counts with the current tokenizer, introduced with Claude Opus 4.7.